The order of connected apps in a Claude suggestion is based on likely usefulness to the person. Connected apps are services the person has linked to Claude, and several may be shown when more than one could help with a request, as with Booking.com and TripAdvisor for trip planning. Partnership arrangements do not determine which app is listed ahead of another.